Pagespool's Video to Text, a transcription plugin in the Claude marketplace, accepts a video in two ways: the user attaches the video or links to the file. From that input the plugin makes a clean, readable transcript with times and speakers. Subtitles are conditional, because the plugin produces them only if the user asks for them.